Two colleagues at a software consultancy in the United Kingdom disagreed over lunch. One was sure Anthropic had already held its developer event in their capital, and the other thought it had only ever taken place in California.

Anthropic's announcement of March 18, 2026 settles the argument in favor of the second colleague. The event is Code with Claude, Anthropic's developer conference. According to the announcement, it had launched in San Francisco the previous year, and the 2026 edition was to reach two new cities. Anthropic's wording was: "After launching in San Francisco last year, we're also bringing Code with Claude to London and Tokyo for the first time." San Francisco stayed on the 2026 list as the returning city. The London event, set for May 19, 2026, was thus planned as the first one there, and the same held for Tokyo on June 10, 2026.